A help desk analyst at an insurance brokerage gets a ticket: Claude Desktop on a Windows laptop isn't using the settings that the employee expected. He needs to know where the app gets its configuration before he escalates.

Claude Desktop on Windows reads three locations, ranked like this:

| Source | Path | Precedence |
| - | - | - |
| Machine policy | `HKLM\SOFTWARE\Policies\Claude` | Highest |
| User policy | `HKCU\SOFTWARE\Policies\Claude` | Middle |
| Local (user) | `%LOCALAPPDATA%\Claude-3p\configLibrary\` | Lowest |

A Group Policy Object or an Intune configuration profile writes to the two registry policy paths, so whatever the company deployed centrally shows up there. He looks under `HKLM` first, because the hives are not merged: when machine policy is present, the app ignores the `HKCU` path entirely. The local `configLibrary\` folder, which holds locally authored values, ranks last.